**Open calls get cut, but only after the archive**

Dropped calls are an expected cost of halting a compromised MCP tunnel in Claude Enterprise. The larger danger is acting too soon: shutting down your own side while the tunnel is still unarchived could leave an attacker's tunnel client as the sole connection. The engineer therefore waits for the Owner to archive the tunnel and then, with no delay, performs the step named Stop the tunnel stack immediately.